**Q: I put `"allowModsToOverrideDenyRules": "true"` in our managed settings for Claude Code's `sec-default` mod. A quoted string counts as on, right?**

No. That option is off unless its value is the literal `true`, so the string `"true"` leaves it off. When the option reads as unset, deny rules and asks (permission prompts) keep holding over the plugins a person installs, with the plain prompt as the one exception. `allowModsToWriteUserSettings` is read the same way and also needs the literal `true`. The reading differs from `allowManagedModsOnly`, which is on unless absent or `false`, so a mistyped `"true"` still locks there. The working form is:

```json
"options": { "allowModsToOverrideDenyRules": true }
```